A quality director opens a summary page and needs to tell whether nothing is outstanding or whether the data simply failed to load. Command-center pages in the Claude for Manufacturing plugin follow a rule called "absent is not zero," set out in the file `absent-is-not-zero.md`. Under it, a section with no data says so. The plugin treats three cases as different: the statement "no open corrective actions in this window," an empty heading, and the statement "we could not read the quality library." The first tells the director that none are open for that window. The third tells them that the library was not read, so the count is unknown. An empty heading tells them neither, which is why a section without data carries an explicit statement.